**Severity guidelines for custom categories in the Claude Code Security Reviewer Action**

The `custom-security-scan-instructions` input of the Claude Code Security Reviewer GitHub Action adds organization-specific vulnerability categories to the security audit. Those custom categories fall under the same HIGH/MEDIUM/LOW severity guidelines as the default categories. A custom "Payment Processing" category, for instance, is subject to the three-level guidelines that also govern a default category such as Input Validation.